Airtree's rule for Claude Cowork output is that all generated content must be verified and reviewed by a human before it is used for decision-making or published. Partner Jackie Vullinghs said the venture capital firm needs to be deliberate and transparent about how AI is used in its workflows, especially with sensitive information. She called it key that the people whose information Airtree holds know there is always a human in the loop when it counts.